# How to Roll Out Claude User Profiles to an Existing Customer Base

These steps are for a platform that already offers a Claude-based product and now wants to adopt user profiles. A user profile gives each end customer an opaque ID that travels with every request made for that customer.

1. **Open a starting resource.** Follow Anthropic's user profiles guide, or update to the latest version of Claude Code and run `/claude-api user-profiles`.

2. **Check your cloud setup before creating anything.** AWS, Google Cloud and Microsoft Foundry can all be used with user profiles, though the setup and the level of support depend on the platform and the model. Some cases call for linking the cloud account to your Claude organization. Anthropic's guidance on using user profiles on a cloud platform should be read ahead of the first profile.

3. **Talk to your account team if the customer list is long.** No cap exists on how many profiles an organization can hold. The creation of profiles is rate limited, however, so contact the account team before creating profiles for a large number of existing customers.

4. **Create the profiles and keep the returned IDs.** Anthropic returns an ID when each profile is created, and that value has to be stored. Your own customer IDs cannot currently stand in for it. To keep a link to your records, add your own ID to the profile as a reference.

5. **Send the stored ID on each request.** Whenever your platform calls Claude for a customer, include the ID that Anthropic returned for that customer's profile.